`.addConfig(...)` is the Java SDK method that adds a per-tool override to the Claude Managed Agents agent toolset, `agent_toolset_20260401`. Its argument is the config type belonging to the tool being overridden, since each built-in tool has a type of its own. For `web_fetch`, that is `BetaManagedAgentsWebFetchToolConfigParams`, created through its builder. The `...` marks where the settings go.

```java
.addConfig(BetaManagedAgentsWebFetchToolConfigParams.builder()...build())
```